**Planning for responses that decline**

Not every response from Claude Fable 5.2 carries out the request, and an application migrating to it needs a branch for the ones that refuse. That branch is entered on `stop_reason: "refusal"` and should look at `stop_details.category`. Beyond detecting refusals, teams on the Claude API or on Claude Models on Google Cloud (Anthropic managed) have one more option worth weighing, currently in beta on those two platforms: `fallbacks: "default"`.